A code-review bot has its delegation rules scattered around: when to use parallel agents is in the system prompt, how many to use is in a user template, and how to double-check findings is nowhere.

Anthropic's orchestration mode example for the Claude API gathers all of this in one place, the description of the Workflow tool, which runs subtasks as parallel agents. That description is the behavioral contract and has four parts:

- **The opt-in rule:** use the tool only on an explicit user request or when a system message confirms the mode is on.
- **Standing consent:** while the mode is on, run a workflow for each substantive task by default.
- **Granularity guidance:** how to size the fan-out.
- **Quality patterns:** a verification wave, a completeness critic, and multiphase sequencing.

Short mid-conversation system messages, on models and platforms that support them, then switch the mode and point to this description.